**The geometry estimate in rfq-to-quote**

The geometry estimate is the output of the design step (step 7) in the rfq-to-quote skill of Anthropic's Claude for Manufacturing plugin. There is one estimate for each line of the inquiry, shaped by the contract in `shared/contracts/geometry-estimate.md`. Its approval field is always emitted this way:

```
approval.status: draft
```

The skill instructs Claude never to mark the estimate confirmed. Turning the draft into something that hours can be derived from is the job of a human estimator at the review point called Gate 3.